**Worked example: reading request-based uptime on the Claude status page**

Under the method that Anthropic announced on December 11, 2026, the Claude status page derives uptime from how many requests succeed. The numbers below are made up to show how the error rules apply to a single five-minute window.

Suppose one window holds 1,200 requests:

- 990 succeed.
- 10 end in server errors, 6 of them with status 529.
- 200 end in client errors (4xx), 150 of them with status 429.

**Step 1: set aside client errors.** Responses in the 4xx range are excluded, 429 among them, so all 200 drop out and 1,000 requests remain.

**Step 2: count failures.** Every server error is a failure, including 529, which gives 10 failures.

**Step 3: take the share.** Of the 1,000 remaining requests, 990 succeeded, a share of 99%.

When looking up real figures, choose the entry that matches the product in use. The status page gives separate request-based uptime for claude.ai, for Claude Code, and for each model class of the Claude API. A developer who calls an Opus-class model through the API would read the Opus-class entry, while someone working in Claude Code would read the Claude Code entry.

For a team's own records, the page offers its daily ranges and monthly numbers for download. The older figure, calculated from posted incidents, can still be found on the page as well. Anthropic said that the new way of measuring leaves customer service level agreements (SLAs) unchanged.